**The `inference:` block for Amazon Bedrock**

An `inference:` block with `provider: bedrock` and a `region` configures a self-hosted Claude Managed Agents server for Amazon Bedrock:

```yaml
inference:
  provider: bedrock
  region: us-east-1
  #model_id_prefix: global.anthropic.
  #model_id_overrides:
  #  claude-opus-5-6: us.anthropic.claude-opus-5-6
```

The commented keys are optional. Without `model_id_prefix`, the server puts `us.anthropic.` before each model ID, which names a cross-region inference profile. Uncommenting the key selects another family of profiles. `model_id_overrides` maps an individual Claude API model ID to a Bedrock ID.